**Finding the session behind a GitLab merge request**

A teammate sends Aisha a link to a GitLab merge request and asks which of her Claude Code sessions is handling it. She used to scan rows labeled like `#1234`, which is not how GitLab refers to merge requests.

Agent view, the research-preview list of background sessions opened with `claude agents`, answers this directly. Claude Code v2.1.233 made two changes for sessions linked to a GitLab merge request. The row's label switched to GitLab's own reference syntax, `!1234`, in place of `#1234`. Pasting the merge request's URL into the dispatch input, the box where new tasks are typed, also began selecting the linked session. Before that release, a pasted merge request URL matched a session only when the session's first prompt contained the URL. On v2.1.233 or later, Aisha pastes the link into that input to select the right row.